**Skills too? Or do workflow-defined agents only get tools?**

Skills are included. In a Claude Managed Agents (beta) workflow run, an inline agent, meaning one that the workflow defines itself, draws its tools, MCP servers, and skills from the session agent, which is the agent the session runs. What it has is a subset of the session agent's set, so it can't hold a tool, server, or skill that the session agent lacks.

The inline agent gets all of them, but the API makes no guarantee of that, so avoid logic that breaks if one is missing. Permission policies travel with the tools: each tool keeps its policy when an inline agent uses it.